**I finished the guided demo in the Agent SDK workshop and understood `build_options()`. How does a breakout's `config.py` end up reaching the SDK?**

It follows the pattern you already saw. In the breakouts of the Agent SDK workshop (anthropics/agent-sdk-workshop, Python), the settings in `config.py` pass to `_build_options()` in `_shared/agent_base.py`. That function produces the `ClaudeAgentOptions` that is handed to the SDK:

```
config.py → _shared/agent_base.py:_build_options() → ClaudeAgentOptions → SDK
```

`_build_options()` uses the same pattern as `build_options()` in the guided demo's `01-guided-demo/agent.py`. The demo is a flip-a-switch version, and the breakout function generalizes it into one that assembles an agent from pre-built components such as tool categories and sub-agents. Comparing the two functions side by side shows how the generalization works.